Without an SDK, checking a scheduled agent's failed triggers in Claude Managed Agents (beta) is a matter of plain GET requests. Each trigger attempt is stored as a deployment run with a `drun_` ID. To pull only the failures for one deployment, filter the list with `GET /v1/deployment_runs?deployment_id=...&has_error=true`. When the run ID is already known, place it in the path of `GET /v1/deployment_runs/{deployment_run_id}`, and include the beta header:

```bash
curl -fsSL https://api.anthropic.com/v1/deployment_runs/drun_01abc124 \
  -H "x-api-key: $ANTHROPIC_API_KEY" \
  -H "anthropic-version: 2026-10-21" \
  -H "anthropic-beta: managed-agents-2026-04-01"
```